**Q: If we switch from Google managed to Anthropic managed Claude on Google Cloud, do I need to re-audit which of our models can use on-demand compaction?**

Not for this feature. Claude Models on Google Cloud (Anthropic managed) and Claude Models on Google Cloud (Google managed) share one model list for on-demand compaction, so a model that is listed on one is listed on the other. The list has 17 models, and it is the same list that applies to Microsoft Foundry (hosted on Anthropic).

On both Google Cloud offerings the feature, which lets your application decide when Claude summarizes a conversation, is a beta delivered through the Messages API. You enable it with the `compact-2026-09-04` beta header in either case.